**Is the "on-call expert" in Anthropic's founder's playbook just a research tool for things like market sizing?**

No, research is only one of three uses that "The founder's playbook: Building an AI-native startup" lists for AI as an on-call expert. Deep research covers competitive analysis, market sizing and financial modeling. Document drafting is the second use, and it spans pitch decks, case studies, investor memos, PRDs and contracts. The third casts AI as a strategic thinking partner, for which Anthropic names devil's advocate analysis, pre-mortems, scenario planning and roadmap optimization. So the playbook expects a founder to turn to AI for gathering information, producing documents and testing strategy.